Text pulled out of a slide deck cannot reveal overlaps, overflow or contrast problems. In such a text dump, an unsourced chart also cannot be told apart from one that carries a proper citation. A visual pass over the slides is what catches these issues, which is why ib-check-deck, the pitch deck quality checker in Anthropic's anthropics/financial-services repository, tells Claude about visual verification: "Don't skip it".